**Two ways forward when an account switch ends Remote Control**

After a change of claude.ai account or organization disconnects Remote Control in Claude Code, you can stay on the new account or return to the old one. Returning takes an extra first step: use `/login` and sign in to the previous account or organization. Staying needs no sign-in, and you get a new Remote Control session under the current account, started from the terminal session or, in VS Code, from a new conversation. Either path finishes with the `/remote-control` command.